A session budget covers every thread of a Claude Managed Agents (beta) session under one shared cap. Its amount is given in cents, so "500" means $5. The cost of each thread is priced at the model served to that thread. As the cap is reached, the threads pause independently of one another.